**Self-test: message threads on the Claude Messages API (beta)**

A message thread keeps a conversation on the server briefly. A *create* request starts it with the full conversation, and *continue* requests add only new messages. Answer each question before reading on.

**1. You have responses A (create), B and C (continues). Which `id` goes in `previous_message_id` next?**
C's. The create request stored the conversation and Claude's reply under A's `id`, and every turn since has passed the `id` of the newest response.

**2. Should the fourth request repeat `system` and `tools`?**
No. The thread keeps the values from the create request. They are sent again only in the new create request of a replay, when you resend the whole conversation.

**3. Which parameter extends a thread's life to 30 minutes?**
None exists. The API picks the lifetime each time it stores a response. Plan for 5 minutes after the last stored response. A longer time is possible, up to 1 hour and varying between responses, but you can't rely on it, and a thread may also end before 5 minutes pass.

**4. Are thread contents written to disk?**
They are never written to durable storage. The conversation, system prompt and tools stay in memory, encrypted under a server-managed key, and are deleted within 1 hour of last use. The feature is still not ZDR (zero data retention) eligible, though it leaves your other ZDR-eligible features unaffected.

**5. Does a thread cache the prompt automatically?**
No. Top-level `cache_control={"type": "ephemeral"}` requests prompt caching on each turn. Omit it and later turns still send only new messages, but nothing is cached unless you add cache breakpoints.